**My understanding is that a Claude Managed Agents session's files are frozen at creation, so a user's mid-conversation upload means starting a new session. True?**

No, the set of files can change after creation. The session resources API lets you add a file to a session that already exists. Upload it with the Files API, then attach it by ID in Python:

```python
resource = client.beta.sessions.resources.add(
    session.id,
    type="file",
    file_id=file.id,
)
print(resource.id)  # "sesrsc_01ABC..."
```

Hold on to `resource.id`. It identifies the resource on the session, looks like `sesrsc_01ABC...`, and is the value you use to delete the resource later. A session still tops out at 500 files. Claude Managed Agents is in beta (header `managed-agents-2026-04-01`), and on Amazon Bedrock sessions get files without the Files API.